**Claude Code Analytics API and the cost endpoint: per-user Claude Code figures**

The Claude Code Analytics API reports Claude Code activity and estimated cost for each user, and Claude Console organizations can use it. It is not the only option. The cost endpoint of the beta Usage and Cost Analytics API, `GET /v1/organizations/analytics/cost`, gives per-user Claude Code cost when filtered to the product and grouped by actor:

```
products[]=claude_code&group_by[]=actor
```